Wen teaches piano and codes on weekends. She wants a small assistant, built with the Claude API in Python, that can handle a request like "remind me to order sheet music a week from today." She isn't sure how to split that job into pieces of code.

The Claude Academy course "Building with the Claude API" implements three tool functions that match her need. A tool function is a Python function that Claude can call when it needs extra data or has to perform an action. The three are getting the current date and time, adding a duration to a date, and setting reminders. For Wen's request, the first supplies today's date, the second handles "a week from today," and the third creates the reminder. The course starts with the date/time function.